The Discord plugin, kept under `external_plugins/discord` in Anthropic's claude-plugins-official GitHub repository, connects a Discord bot to Claude Code through an MCP server. Discord permits direct messages (DMs) only between accounts that share a server, so the set of people able to DM the bot follows from where the bot is installed. If it sits in one private server, only that server's members can reach it. If it sits in a public community, every member of that community can open a DM with it.